Custom data retention controls, which determine how long Claude stores an organization's chat and project data, are available to customers on the Claude Enterprise plan. Access to the setting depends on role: a user must be either a Primary Owner or an Owner to set custom retention periods for the organization. Members holding any other role cannot set these periods.